**`engagementContext.engagementId` and `engagementStatus.state`**

`engagementContext.engagementId` and `engagementStatus.state` are the two paths from which the Contact Center web example in the Zoom plugin, a partner-built Claude plugin in anthropics/knowledge-work-plugins, reads the engagement ID and the engagement status. The same paths are used on API responses (`ctx`, `status`) and on event payloads (`evt`). Every read uses optional chaining, and the ID falls back to an empty string when it is missing.

```javascript
// API responses
currentEngagementId = ctx?.engagementContext?.engagementId || "";
render(currentEngagementId, status?.engagementStatus?.state);

// Event payloads
currentEngagementId = evt?.engagementContext?.engagementId || "";
const state = evt?.engagementStatus?.state;
```